**Signing in to AWS inside Claude Desktop on 3P without the AWS CLI**

Users of Claude Desktop on 3P, the app's third-party inference deployment, can sign in to AWS from within the app, with no AWS CLI, from version 1.6259.0. This has no effect with Amazon Bedrock Mantle, which ignores all `inferenceBedrockSso*` keys; per-user IAM Identity Center authentication calls for the standard Amazon Bedrock provider. The setup takes four string values. Three of them are `inferenceBedrockSsoRegion`, `inferenceBedrockSsoAccountId` and `inferenceBedrockSsoRoleName`. The one that enables the sign-in is the **AWS SSO start URL**, whose key is `inferenceBedrockSsoStartUrl`.